**Label reference for self-hosted sandboxes**

Three labels locate sandboxes on a self-hosted Claude Managed Agents server:

| Selector | What it matches |
|---|---|
| `label=cma-server.session=<session ID>` | Docker Compose containers |
| `anthropic.com/session-id=<session ID>` | `sandboxes` on GKE, or `sandboxclaims` on other Kubernetes, in the `cma` namespace |
| `anthropic.com/role=sandbox` | sandbox pods |

When a lookup by session comes back empty, verify the session ID, then confirm that you're on the right Docker host or in the right namespace.